From setup to teardown, a Zoom Contact Center integration passes through five stages. Context and identity are initialized first, and only then is a channel service started. The third stage handles engagement events and context switches, the fourth persists workflow state scoped to the engagement, and the last ends and cleans up the channel services. The Zoom plugin for Claude presents this order under the heading "Core Architecture" in its Contact Center Integration guide.